**Refreshable shared artifact in Claude Cowork**

A shared artifact is an output that Claude Cowork can create for an ad performance recap and that the user can refresh from the underlying data. It gives stakeholders one link to the results. When the data updates, the artifact is refreshed, so nobody has to re-send a deck. Cowork writes the artifact link back to the working folder, alongside the analysis and the recap deck.